A pricing tool asks for a bare total with no working shown, then appends a rate table as a `role: "system"` entry directly behind the question. On Claude Sonnet 5.6 this arrangement can yield a wrong answer, and instructions in that position carry the same risk as reference text. The remedy is to merge the table into the user message, ahead of the question. This calculation caveat is a listed limitation of mid-conversation system messages in the Claude Messages API and is specific to Claude Sonnet 5.6.